**Worked example: three servers and Claude Code's `managedMcpServers` setting**

Suppose an administrator wants everyone at a company to start using Claude Code with an identical set of MCP servers. The tool for this is `managedMcpServers`, a managed setting through which an organization gives HTTP or SSE MCP servers to every Claude Code user from day one. A server delivered this way is called a managed server.

The administrator has three candidates, each already described in a `.mcp.json` file. The first is an HTTP server, the second is an SSE server, and the third has an entry that names a command to run. Because `managedMcpServers` uses the same entry shape as `.mcp.json`, all three entries are already in the right form, and the administrator places them in the setting.

Only two of the three reach users. The HTTP server and the SSE server are provided to everyone. The third entry is skipped, since the setting skips entries that name a command to run.

Later the administrator decides that the SSE server should be off. Leaving it out of `allowedMcpServers` would not accomplish this, because `allowedMcpServers` governs only the servers that users add themselves, and this server came from the organization. The setting that keeps a managed server off is `deniedMcpServers`, so the administrator uses that one for the SSE server. The HTTP server remains as the one managed server that users have.